**Q: Tax features in Legistry for Claude?**

The Legistry connector's listing names three tax capabilities. Claude can fill out the tax registration questionnaire (Fragebogen zur steuerlichen Erfassung), view ELSTER processes (ELSTER-Vorgänge), and prepare messages to the tax office (Finanzamt). The tool list includes `create_steuerliche_erfassung`, whose name matches the questionnaire. Each verb marks a different scope: the questionnaire is filled out, ELSTER processes are viewed, and messages to the Finanzamt are prepared. All of this applies to the German GmbH or UG companies that you have access to in Legistry.